Keeping a memory store's local files untouched takes more than attaching the store as `read_only`. In self-hosted sandboxes for Claude Managed Agents, a beta feature, MCP servers and custom tools that you serve from the sandbox hold the worker's permissions and can modify those files. Withhold any of them that write to the sandbox's filesystem. One more route must be closed for the agent: the commands it runs, which you stop by disabling the `bash` tool.